`rbac_group_id` and `organization_id` are two Usage and Cost Analytics API (beta) dimensions that fail with an error when they don't apply, where most others would be `null`. `rbac_group_id` errors if teams aren't available to the organization. `organization_id`, along with its filter (`organization_ids[]` in a curl query string, `organization_ids` in the Python SDK), errors for every caller other than a parent organization's key.